Anneke runs operations for an online shop, and her team sometimes skips steps when releasing in a hurry. She wants the procedure written down once, including a way back if something breaks.

The `/deploy` example in the plugin-dev plugin's command-development skill (anthropics/claude-plugins-official) is a Claude Code slash command laid out as that procedure. It sets `allowed-tools: Bash(kubectl:*), Read` and takes the environment as `$1` and the version as `$2`. The checks come first, the third using inline bash:

```markdown
**Pre-deployment Checks:**
1. Verify $1 configuration exists
2. Check version $2 is valid
3. Verify cluster accessibility: !`kubectl cluster-info`
```

Five deployment steps follow: update the deployment manifest with the version, apply the configuration to the environment, monitor rollout status, verify pod health and run smoke tests. A rollback plan asks for the current version to be documented in case issues occur. The last line is "Proceed with deployment? (yes/no)".